**Hi! First time building the daily Security posture check. Is every stored activity and every control fair game for comparison?**

Some are filtered out first. Among your stored Compliance API attestation activities, only five `action` values take part: `attested`, `changed`, `renewed`, `cleared`, and `lapsed`. Leave any other out of the whole check, and flag each new `action` value for review once.

In the endpoint response, skip entries whose `status` is `descriptive`, `not_applicable`, or `not_evaluated`. A run on which a control is `not_evaluated` does not count for that control.

Finally, a stored activity may name a control that has no entry in the response. There is nothing to compare, so report it as not in the response, and never as Passed (`passed`).